The sales sample tasks on Anthropic's Claude product overview page cover three jobs, each displayed on "Opus High." Claude writes a pre-call account brief in Microsoft Word from Salesforce history and a Slack deal thread. It builds a five-slide QBR (quarterly business review) deck from Salesforce seat and usage exports. It also reads Gong call transcripts and drafts updates to Salesforce opportunities, covering next steps, notes, methodology and competition, and saves nothing because the user asked to see the changes first.